The Zoom REST API does not "join" a meeting as a client, according to the REST API skill of the Zoom plugin for Claude, a partner-built plugin in Anthropic's knowledge-work-plugins repository. For an embedded or automated participant, the skill says developers typically look at one of two routes, depending on the end goal. One is the Meeting SDK, with its embed, join and start flows. The other is bot-style patterns: the Linux Meeting SDK, or RTMS for media access.